**In the Claude Academy anatomy explorer example, what does Claude actually hand back? A mockup?**

It's a working app. Claude builds a fully functional React application that carries the visual design, interaction patterns and educational content described in the prompt. You can use it immediately in the artifact viewer, the window beside the conversation where Claude shows standalone interactive outputs called artifacts. In the example, the app switches between full-body and brain views, shows a structure's name, UBERON ontology ID and primary function on hover, opens deeper information on click, and filters by body system with tabs. Claude reports populating approximately 40 structures, and the sound feedback is muted by default.